A cloud integrations engineer needs requests for one hosting platform to be signed and slightly rewritten before they go out from the Anthropic SDK for Ruby. His first draft puts that logic somewhere that does not run through the platform client's middleware, and he asks a teammate whether the placement matters.

It does under the repository's own rules in `REVIEW.md` of anthropics/anthropic-sdk-ruby. Request rewriting, signing or response decoding for one platform is reported as Important when it does not run from that client's `provider_middleware`. The same file defines a middleware as an object with `#call(req, nxt)`. The rule names all three kinds of work, so it would apply equally if he later added code to decode that platform's responses. He moves the signing and rewriting so that they run from the client's `provider_middleware`.